**What does the async loop do with a max_tokens stop?**

*I'm adapting Anthropic's example Python loop for async tools on the Claude Messages API. I see handling for tool calls and for `end_turn`. What if the response hits `max_tokens`? Does it get saved to the history?*

It isn't saved. When a response stops for a reason other than a tool call or the end of Claude's turn, with `max_tokens` as one example, the loop ends and that response stays out of `messages`.

Calls answered earlier with `status: "running"` are still cleaned up. The example's `finally` block runs when the loop stops: it adds unsent final results to `messages`, stops the work of each running call, and records a `failed` result for each of those calls.